**Retooling prompts in Claude**

Retooling a prompt means reworking the text that is sent to Claude. The Claude Help Center suggests considering this step in two situations: when Claude's responses are too brief, and when they are only partially complete. In either case, the prompt is the part to reexamine and revise, since it is the input that the person writing to Claude controls directly.